A comic-script collaborator used to slide its cache marker forward each turn, deleting it from the old message and adding it to the newest. After the app switched to sending only new messages, that routine had nothing to edit.

In message threads, a beta on the Claude API (header `message-threads-2026-08-12`), a `cache_control` breakpoint stays where it was sent. Moving or removing it would mean sending the earlier message again, which a continue request can't do. Add a breakpoint to each new request and leave the old ones alone, since stored ones don't count toward the limit of 4 per request.

Cleanup matters during a replay, when the full conversation goes out in a new `"thread": {"type": "create"}` request. Remove hand-placed breakpoints from the earlier messages and keep one on the last block, so the request stays within 4.